**The `claudeai-` prefix on marketplace names**

`claudeai-` starts the local name under which Claude Code (v2.1.273 or later) registers a plugin marketplace added from claude.ai. The local name is derived from the name claude.ai lists the marketplace under. A marketplace listed as "Organization library" becomes `claudeai-organization-library`. Use that local name when installing the marketplace's plugins:

```bash
claude plugin install <plugin>@claudeai-organization-library
```